Prevention and audit call for different tools in a Claude Enterprise organization. Suppose a team has a working-hours rule and wants prompts outside those hours rejected before the model sees them. That goal requires an inline verdict from a server run by the organization or its vendor, so it points to Inference hooks. Suppose instead that the team wants to look back at chats and activity that have already happened. Looking back is an audit task, and it points to the Compliance API.